**Reducing `max_tokens` on an older model that thinks**

Shrinking `max_tokens` can break a Claude API request to an older Claude model that uses a fixed thinking budget. The budget has to stay strictly below `max_tokens`, and it also has a floor of 1024 tokens. A `max_tokens` of 1024 therefore leaves no valid value, while 2000 leaves room for the minimum. On these older models the budget is the N in `thinking: {type: "enabled", budget_tokens: N}`, as in this TypeScript fragment:

```typescript
max_tokens: 2000,
thinking: { type: "enabled", budget_tokens: 1024 },
```